A graduate student heard that Claude can now work in her apps while she carries on with other things. Before she goes looking for it, she wants to check whether her setup qualifies.

Background mode for computer use, announced by Anthropic on September 2, 2026, has three conditions. It runs in the Claude Desktop app on macOS. It is for individual accounts. And the account must be on the Pro or Max plan. The feature is in beta. If the student has a Mac with Claude Desktop and an individual Pro or Max subscription, she can use Background mode in Claude Cowork and Claude Code, where Claude clicks, types, and opens apps in the background.